After switching on the block against non-Claude Code programs, Priya, an IT administrator at a game studio, finds that a contractor's script still gets model responses. The contractor belongs to no group that her policies cover.

That is how `require_loaded_settings: true` works in the Claude apps gateway. The gateway returns `403` for requests missing the header Claude Code sends after loading managed settings, but it checks only developers who match a policy with Claude Code settings. To check more developers, Priya adds a policy that matches them.

Before deploying it, she looks at what those developers already receive from their MDM (device management) policy or local `managed-settings.json`. Once the gateway delivers settings, Claude Code by default ignores most keys in those sources. She therefore copies the deny rules, hooks and other settings she needs from them into the new gateway policy.